# Decision guide: which Claude browser defaults need an admin's action?

Three browser-related settings for Claude Team and Enterprise plans start in different states. Claude in Chrome is the extension that works in a user's open Chrome page. **One-time sign-in codes** lets Claude find a code in connected apps for the user to approve. **CAPTCHAs and other human checks** lets users select **Let Claude try** when a site shows a CAPTCHA, for example in Claude in Chrome or in the built-in browser of Claude Desktop.

| Setting | Team | Enterprise | HIPAA enabled |
| - | - | - | - |
| Claude in Chrome | On | On unless already disabled | Off until an Owner or Primary Owner turns it on in **Organization settings** |
| **One-time sign-in codes** | On | Off; on by default from January 19, 2027, where available, unless an owner has kept it off | Not available |
| **CAPTCHAs and other human checks** | Off | Off | Not available |

**If you want users to complete CAPTCHAs themselves,** no action is needed. They can still finish a check while the setting is off.

**If you run a Team plan and don't want the extension or found codes,** turn each one off, since both start on.

**If you run an Enterprise plan and want codes to stay off past January 19, 2027,** leaving the setting alone isn't enough. Open **Organization settings > Capabilities** before January 18 and click **Keep disabled** under **One-time sign-in codes**, even though it already appears off.